**Troubleshooting: an Agent Skill's description fails its trigger tests**

These entries assume a set of eval queries, labeled should-trigger or should-not-trigger, that test the `description` field in a skill's `SKILL.md`.

**Should-trigger queries do not invoke the skill.** The description may be too narrow. Broaden its scope, or add context about when the skill is useful.

**Should-not-trigger queries invoke the skill anyway.** The description may be too broad. State more specifically what the skill does not do, or clarify where it ends and adjacent capabilities begin.

**Failed queries pass after an edit, but new phrasings still fail.** Check whether the edit copied specific keywords from the failed queries. That is overfitting. Work out the general category or concept those queries represent and describe that instead.

**Several rounds of small edits change nothing.** Try a structurally different description. A new framing or sentence structure may break through where incremental tweaks cannot.

**Five iterations have passed without improvement.** Five is usually enough, so the problem may lie in the queries. They may be too easy, too hard or poorly labeled. Also check that they read like real prompts, which carry context that generic test queries lack. Realistic queries include file paths such as `~/Downloads/report_final_v2.xlsx`, personal context such as "my manager asked me to...", specific details such as column names, company names and data values, and casual language with abbreviations and occasional typos.

**The description keeps getting longer.** Descriptions tend to grow during optimization. After every revision, check that the text remains under the 1024-character limit.